A greenhouse-monitoring startup writes daily plant-health summaries with Claude, using Anthropic's AWS client. Its developer assumes the header change announced for the main client doesn't reach a key stored in `ANTHROPIC_AWS_API_KEY`, and leaves a log filter matching `X-Api-Key` untouched.

The assumption is wrong. With the SDKs for API version `2026-10-21`, that variable and the AWS client's key option go out as `Authorization: Bearer <key>`:

- Python: `api_key` of `AnthropicAWS`
- TypeScript: `apiKey` in `@anthropic-ai/aws-sdk`
- Go: `APIKey` in `aws.ClientConfig`
- PHP: `apiKey` of `Anthropic\Aws\Client`
- Ruby: `api_key:` of `Anthropic::AWSClient`
- C#: `ApiKey` in `AwsClientOptions`, in the `Anthropic.Aws` release that depends on v13 of `Anthropic`

Java differs, since `apiKey` on its `AwsBackend` builder was already a bearer token. The log filter should be changed to match `Authorization`, along with any proxy or test stub that reads the old header.